# Troubleshooting: a Claude Enterprise member can't use a feature

**Symptom.** A member of a Claude Enterprise organization whose role is set to "Custom" reports that a feature, such as Cowork, is missing. Work through these causes in order.

**1. The change is still taking effect.** Edits to custom roles may need as long as 15 minutes to apply. If the role was saved recently, wait out that window and ask the member to refresh their browser, which may be necessary before new access shows.

**2. The feature is off for the organization.** Check Organization settings > Capabilities. A custom role cannot grant a feature that is toggled off at the organization level, whatever its Capabilities tab says. Features controlled per group have to be enabled organization-wide, and turning them on requires the Owner role.

**3. No role grants it.** This cause is likely when a colleague with the built-in User role has the feature and the "Custom" member does not. User-role members inherit organization-enabled capabilities automatically, while "Custom" members inherit none of them. Look at the groups the member belongs to and confirm that at least one has a custom role that explicitly grants the capability. If none does, add the capability to one of those roles, or add the member to a group whose role has it.

**4. The seat type blocks it.** On dual-seat Enterprise plans, custom roles don't override seat restrictions, so a member on a Chat-only seat can't use Claude Code even when a role grants it.